A request that adds a workspace to a telemetry destination in the Claude API may carry a version string, a set of beta values, both, or neither, since each of these headers is optional. The string header is `anthropic-version`, with `2026-10-21` as an example value. The other is `anthropic-beta`, whose type is an array of AnthropicBeta. Both belong to the beta endpoint Add a Telemetry Destination Workspace.